**I ran `assess` and `map` from the code-modernization plugin but skipped `extract-rules`. I assume modernize-brief needs all three before it will write anything?**

That depends on the kind of move. The modernize-brief command tells Claude to read `ASSESSMENT.md`, `topology.json` and the `.mmd` files beside it in `analysis/$system/` first. It also needs `BUSINESS_RULES.md`, unless the work is a same-technology uplift according to the intent or the assessment. An uplift keeps the code, so its Behavior Contract is the recorded baseline and `extract-rules` can wait.

For any other move you are right. These files come from `assess`, `map` and `extract-rules`, which run first, and the command instructs Claude to say so and stop if a required one is missing. `TOPOLOGY.html` is never read, since it is a viewer with the data minified inside.